**Should I just add `aws_region=` to every Bedrock client in the codebase as part of the `anthropic` 1.x move?**

Check first, because some of those calls may need no edit. The `anthropic` Python SDK 1.x requires a region, but it doesn't have to come from the constructor. For each `AnthropicBedrock()` or `AsyncAnthropicBedrock()` call that lacks `aws_region=`, look at the places where a deployment can supply one: env files, Dockerfiles, deployment manifests and AWS profile config in the repo. When one of them demonstrably provides a region, the call works unchanged. When none does, that call needs `aws_region=` or an `AWS_REGION` variable, or it raises `ValueError` at construction. If you can't tell, don't make up a region. Note the call site and confirm the right value with whoever owns the deployment.